An analyst at a pension fund, Keiko, spends her days on a bond portfolio. She needs prices, details of individual bonds, risk figures and what-if scenarios, and she is checking whether she could reach such things from Claude.

Five tools in the LSEG Connector's Claude marketplace listing concern bonds and fixed income. The connector comes from LSEG, London Stock Exchange Group, and the five are:

- `bond_price`
- `bond_future_price`
- `fixed_income_bond_reference`
- `fixed_income_risk_analytics`
- `yieldbook_scenario_calculation`

The names line up with Keiko's list: the first two refer to prices of bonds and bond futures, the third to bond reference, the fourth to risk analytics and the fifth to scenario calculation. According to the listing, the connector lets users perform complex calculations and analyze financial instruments through natural language. She can install it by choosing "Add to Claude" on the listing titled "LSEG".